**Briefing: Advice and Action in the vidIQ Plugin for Claude**

**Subject.** The vidIQ plugin in the Claude plugin marketplace includes `vidiq-get-started`, `vidiq-channel-audit`, `vidiq-new-upload-review`, `vidiq-next-video-planner`, `vidiq-comment-insights`, `vidiq-competitor-watchlist`, and `vidiq-mcp-specialist`. This briefing contrasts two of those seven components: one that is limited to analysis and recommendations, and one whose duties extend to jobs and account changes.

**The component that advises.** `vidiq-channel-audit` reviews a YouTube channel over a period of 30, 60, or 90 days, and the channel has to be an authorized one. Within the chosen period it compares three things: performance, formats, and portfolio patterns. The outcome is a set of recommended actions that are led by evidence. Two limits are part of its description. It generates no content, and it changes no state.

**The component that also acts.** `vidiq-mcp-specialist` works with vidIQ MCP to research creator opportunities and channel performance. It directs each request to the right workflow. It also takes on media jobs and account changes, with the condition that the account changes are authorized.

**What they share and where they part.** Both deal with how a channel performs, and both descriptions carry an authorization condition. For the audit, the condition applies to the channel under review. For the specialist, it applies to changes made to an account. A creator who wants a review of the past 60 days with nothing altered is describing `vidiq-channel-audit`. A media job or an authorized account change falls within the description of `vidiq-mcp-specialist`.